**Q: Experienced API user here. When a conversation leaves Claude Fable 5.2, which models still see its reasoning? I figured its own fallback targets surely would.**

Being a fallback target doesn't grant that. Reasoning from Claude Fable 5.2 or Claude Mythos 5.2 survives a switch between those two, and it survives a switch to Claude Opus 5.6. For a turn that runs on any other model, the Claude API drops their thinking blocks.

The turns that lose the reasoning include retries on Claude Fable 5.2's permitted fallback targets. Outside the Fable 5.2 and Mythos 5.2 pair, Claude Opus 5.6 is the only exception to the drop.